# Troubleshooting: a key or policy is ignored after a change to Claude Code managed settings

These entries apply to Claude Desktop on third-party (3P) after an administrator creates or edits Claude Code managed settings, the administrator policy for Claude Code.

**The sandbox limits or allowed MCP servers from Claude Desktop stopped applying.**
Check whether the machine just received its first managed settings, and whether they omit `parentSettingsBehavior`. Without the value `"merge"`, Claude Code by default ignores the managed policy values that Claude Desktop supplies, even when the settings contain only one key on an unrelated subject. First settings need `"parentSettingsBehavior": "merge"` next to the new key.

**A key in `managed-settings.json` has no effect.**
Look for a Claude Code configuration profile on macOS, or the `Settings` registry value under `HKLM\SOFTWARE\Policies\ClaudeCode` on Windows. With either one present, Claude Code by default ignores most keys in the managed settings files. Move the key into the profile or the registry value, unless your setup guide rules those out.

**The key is on the device, but a Code session still ignores it.**
Find out whether the session gets server-managed settings or the `code` settings of a Claude apps gateway. Such a session ignores most keys in the device's managed settings by default. Add the key to the server-managed or gateway settings too, unless the guide rules those out. Those settings also reach Claude Code outside Claude Desktop, for example in the terminal.

**Enterprise Admin Console settings no longer apply in the terminal or in VS Code.**
This affects developers who sign in to the Enterprise Admin Console from Claude Code. New managed settings must also name your organization. If they don't, Claude Code in the terminal and in VS Code ignores the console settings.